**Questions and answers about Prophecy DataGPT**

*What does the plugin take off a business user's hands?*
Prophecy says that DataGPT, its plugin for Claude, takes on the data work behind an answer. That means pulling messy data from different systems, cleaning it and joining it, and carrying it through to finished analysis and reports while the user stays in the conversation.

*Can it deal with spreadsheets?*
According to Prophecy, yes. Messy Excel workbooks with many tabs are turned into clean tables on the company's data platform.

*Whose definitions does a report follow?*
The team's own. Prophecy describes business teams moving from raw data to a trusted report in plain language, with their definitions applied.

*How is a figure verified?*
Prophecy's claim is that any number can be checked, because the workflow and the code accompany every answer.

*Does a recurring report have to be requested from scratch?*
Approved workflows can be run again on new data, identically each time, and they can also be put on a schedule, Prophecy says.

*Which tools carry the databox name?*
The marketplace listing shows ten: `prophecy_databox`, `prophecy_databox_copy`, `prophecy_databox_create_folder`, `prophecy_databox_delete`, `prophecy_databox_download_file`, `prophecy_databox_list`, `prophecy_databox_move`, `prophecy_databox_preview_file`, `prophecy_databox_search` and `prophecy_databox_upload_file`.